A technical writer hits a problem midway through a Claude Code session and would like to report it, but she does not want to compose the whole account from scratch. Claude Code 2.1.247 added the `SendFeedback` tool for this case. When something goes wrong in a session, Claude can use it to draft a feedback report.

The draft is hers to handle. She opens `/feedback`, reviews what Claude wrote, and sends it from there:

```
/feedback
```

Claude's part is the drafting, while reviewing and sending belong to the user. Her colleague at the next desk would rather not have drafts prepared at all, and he can turn the feature off with the `feedbackDrafts` setting.